Sales users who want to prospect, enrich leads, load outreach sequences or query sales analytics from inside Claude Code or Cowork can do so through a connection to Apollo.io. That connection is made by an MCP (Model Context Protocol) server, and the integration is described as one-click. It is offered in the Claude plugin marketplace under the name Apollo.